An engineering director wants her teams choosing from a short list of models. Her administrator customized the menu through `modelPicker` in Claude Code's settings, but people in the desktop app still see more models than intended.

In a local session of Claude Desktop's Code tab, the model picker doesn't follow `modelPicker`. It lists the models available to each user's account. The key that limits them is `availableModels`, a model restriction that is enforced in Desktop's Claude Code sessions the same way as in the terminal CLI. The administrator should set `availableModels` in the managed settings that reach those local sessions. There's no need to remove `modelPicker`, since it still applies in the terminal. The separate `model` key isn't a limit either: it sets the starting model, and users can still pick another for a session.